**If `thinking.types.disabled` is true, is a request with thinking off guaranteed to go through? And why is it true on a model with no thinking?**

There is no such guarantee. In the Claude Models API, the `disabled` and `between_tools` entries under `capabilities.thinking.types` are false exactly when sending that type gets a 400 from the model. Both types turn thinking off; `between_tools` additionally returns short progress updates between tool calls as thinking blocks. A true value means the type is accepted, yet the request can still be rejected for some other reason, such as an effort level the model doesn't permit with thinking off. As for your second question, `disabled` is reported as true on models that do not support thinking.